`MessageAccumulator::forMessages()` and `MessageAccumulator::forBetaMessages()` are the two ways to create an accumulator in the Claude PHP SDK, the object that turns stream events into a complete message. `forMessages()` serves streams from `$client->messages`. `forBetaMessages()` serves streams from `$client->beta->messages`. The class lives in `Anthropic\Lib\Streaming`.

```php
use Anthropic\Lib\Streaming\MessageAccumulator;

$accumulator = MessageAccumulator::forMessages();         // $client->messages
$betaAccumulator = MessageAccumulator::forBetaMessages(); // $client->beta->messages
```